# Pre-rollout checklist for a managed MCP server in Claude Desktop

Before you offer a remote managed MCP server with OAuth sign-in to Claude Desktop users, work through these checks. Each one heads off a specific sign-in failure.

**1. Ask the network team about MCP traffic, not only the host.** A firewall or secure web gateway can identify the connection as Model Context Protocol (MCP) traffic and block it even though the server's host is on the allowed list. Request that MCP traffic to that host be allowed.

**2. Confirm whether the identity provider registers clients automatically.** With **OAuth** set to **Auto-register** and a provider that requires a registered client, users get "Couldn't connect to {server} because it doesn't support automatic client registration". For such a provider, register a public client with redirect URI `http://127.0.0.1:53280/callback`, choose **Bring your own client**, and enter the **Client ID**.

**3. Find out whether a secret is needed too.** Box and Google Cloud are two servers for which a registered client alone isn't enough; both need the client's secret as well.

**4. Verify the registered redirect URI.** If the authorization server rejects it, the symptom is a callback timeout in `main.log` on the user's device. The same entry appears when a user simply takes too long to sign in, so check the URI and then retry the sign-in. Users have 30 minutes, or 120 seconds before Claude Desktop 20.3155.0. A sign-in started from a test in the in-app configuration window always has 120 seconds.

**5. Check for software that uses the callback port.** Claude Desktop listens on `53280` by default. Should sign-in fail with a port-in-use error, another process has that port: release it and have the user sign in to the server again.